**Phrasebook: plain-English wishes in `clear_tool_uses_20250919` syntax**

Tool result clearing is a server-side strategy of context editing, a beta feature of the Claude API (header `context-management-2025-06-27`). It removes older tool results once a conversation passes a threshold. This table converts what a developer wants into the field that expresses it.

| You want to say | Option | What you write |
| --- | --- | --- |
| "Begin once the prompt goes over 30,000 tokens." | `trigger` | `{"type": "input_tokens", "value": 30000}` |
| "Leave the three newest tool uses in place." | `keep` | `{"type": "tool_uses", "value": 3}` |
| "Remove no fewer than 5,000 tokens per clearing." | `clear_at_least` (optional) | `{"type": "input_tokens", "value": 5000}` |
| "Hands off web search." | `exclude_tools` | `["web_search"]` |

The grammar has two patterns. Quantities are objects: `type` gives the unit and `value` gives the number, and that holds for `trigger`, `keep` and `clear_at_least`. Exclusions are a bare list of strings.

Those strings come from a tool's `name` field. A tool definition also carries a versioned `type`, and the two are easy to confuse:

```python
tools = [
    {"type": "text_editor_20250728", "name": "str_replace_based_edit_tool", "max_characters": 10000},
    {"type": "web_search_20250305", "name": "web_search", "max_uses": 3},
]
```

Given these Python definitions, `"exclude_tools": ["web_search"]` shields web search from clearing, and the text editor's results remain eligible. The versioned string `web_search_20250305` belongs in the tool definition and is not the identifier that the exclusion list uses.

All four options sit next to `"type": "clear_tool_uses_20250919"` in one dictionary, which goes in the `edits` array of `context_management`. Tool calls answered with `status: "running"` (async tools), along with their results, are never cleared under any of these settings.